**Operating a print shop's old job queue**

A print shop's job-queue program has windows and buttons but no programmatic interface, so a developer built an agent that works it on screen. The agent uses computer use with Claude Sonnet 5.5 on Amazon Bedrock and declares the `computer_20251124` tool. The developer budgets ten minutes to change the model to Claude Sonnet 5.6.

Changing the model is only part of the job. Claude Sonnet 5.6 returns a 400 error for `computer_20251124`, even though Claude Sonnet 5.5 accepts it on Amazon Bedrock. Computer use on Claude Sonnet 5.6 requires the `computer_toolset_20260801` toolset. The migration has two parts: move the request to the toolset, and update the agent loop, the code that carries out Claude's actions and reports results. Because this fix changes the tools, it belongs in new conversations rather than ones in progress.